An inside sales coordinator has quote inquiries waiting on customers to answer questions, and she wants to know when one counts as gone cold. Claude for Manufacturing calls this RFQ staleness, where RFQ means request for quotation: the number of business days an inquiry may sit with the customer before it is stale. The default is 5 business days. Until the plant supplies its own figure, the value is labelled so that nobody mistakes it for a plant decision:

```markdown
- **RFQ stale after:** 5 business days (default, not plant-set)
```

Setting the `MFG_RFQ_STALE_DAYS` variable overrides it, in the same way the plugin's rate variables work.